**What did Anthropic claim file creation would actually save people?**

In its September 9, 2025 announcement, Anthropic said that Claude's file creation "turns projects that normally require programming expertise, statistical knowledge, and hours of effort into minutes of conversation." The company named customer segmentation analysis, sales forecasting and budget tracking as uses, saying that Claude handles the technical work and produces the files the user needs. The comparison of hours to minutes is Anthropic's own description of the feature.